**Console settings depend on the Claude Desktop release**

An Enterprise Admin Console setting for Claude Desktop 3P takes effect only on Claude Desktop releases that support it. A device running an earlier release gets a new restriction only after it updates. The configuration changelog lists the release that added each configuration key, so it tells you which version a device needs for a given setting.